**Q: I added some heavier commands to my Claude Code status line script and the numbers now look out of date. What's going on?**

A slow script blocks the status line from updating until the script completes, so you end up looking at stale output while it runs. Claude Code shows a script's output only once the script has exited with code 0, which makes total run time the thing to reduce. Keep the script fast. It runs frequently during active sessions, and commands like `git status` can cause lag, so cache slow operations instead of repeating them on each run. A slow script can also be cancelled if a new update triggers before it finishes.